Specifying the chart type and asking for speaker notes are two ways to get a better slide draft from Claude Cowork. "Use a waterfall on the drivers page" gets the chart type that survived the last board review. Adding "put the supporting detail in the notes pane, not on the slide" keeps the page clean while leaving the backup one click away.